`TOOL_CATEGORIES` in a breakout's `config.py` accepts six category names in Anthropic's Python Agent SDK workshop (`anthropics/agent-sdk-workshop`): `schedule`, `knowledge`, `support`, `ops`, `code` and `memory`. A tool category is a named group of pre-built tools, so listing one name enables the tools that belong to it. All six are available in every breakout.

```python
TOOL_CATEGORIES = ["schedule", "knowledge", "support", "ops", "code", "memory"]
```